Hoping to build a regression set for a fitness-coaching app, a developer plans to parse the encrypted prompt-and-response data that Anthropic stores in his company's bucket. He assumes that owning the bucket means he can open everything in it.

The data he has in mind is Sealed Safety Data, one of the data categories in Enterprise Frontier Safeguards (EFS), which is in beta. It consists of prompts, responses, and model reasoning, encrypted in Anthropic's format. It exists for automated safety monitoring, and his team can't read it, even in storage that it owns. It sits in his bucket because EFS requires customer-owned storage, meaning a bucket in your own cloud account, for Sealed Safety Data. For text that people can read, he should turn to Transcripts, which are readable copies of a prompt and response meant for his team.